A refusal under one storage setting stops the whole workspace save, which can hold up the setting you care about. On Claude Platform, Enterprise Frontier Safeguards (beta) gives you a way to save only the Amazon S3 bucket chosen for **Sealed Safety Data storage**. Open **Safety Case and Transcript storage** and, if the page lists it, pick **Not copied to your storage**. If no such choice is shown, your Anthropic account team is the next contact.